`HTTPS_PROXY` is bypassed when a self-hosted Claude Managed Agents server talks to a Git host. Clones and pushes travel from the server straight to the host, whether that is GitHub or another one listed in `git.allowed_hostnames`. Configuring the proxy therefore does nothing for Git connectivity, and your network has to allow the direct connection between the server and the Git host.